**Claude Code's display looks glitchy lately. How do I test whether the new renderer is to blame?**

Opt out and compare. A rewritten terminal renderer is rolling out, and in Claude Code v2.1.326 or later `CLAUDE_CODE_NEW_RENDERER` controls it: `0` opts out, `1` opts in.

```bash
export CLAUDE_CODE_NEW_RENDERER=0
claude
```

If the glitch disappears, you can narrow it further on v2.1.341 or later with `CLAUDE_CODE_NEW_PAINTER`. That variable works inside the rewritten renderer, choosing the earlier painting code with `0` or the rewritten painting code with `1`. To try the new renderer with the earlier painting code:

```bash
export CLAUDE_CODE_NEW_RENDERER=1
export CLAUDE_CODE_NEW_PAINTER=0
claude
```